**Decision guide: what the Claude Science move means for each plan**

Anthropic announced on December 15, 2026, that its research product Claude Science was leaving its standalone app for Claude on web and desktop. What a user should expect depends on the plan.

**If the plan is Pro, Max, or Ultra:** Anthropic said the standalone app would be available until December 16, 2026. Existing work can be moved into Claude at any time.

**If the plan is Team:** The app's end date was the same, December 16, 2026. Before work can be moved, an admin may need to allow it. Inside Claude, Team users can share their work so that colleagues can pick up where they stopped.

**If the plan is Enterprise:** The standalone app was to remain available until January 8, 2027. As on Team, an admin may have to permit the move first, and sharing work with colleagues is available inside Claude.

**On any of these plans:** The route for moving is claude.ai/move-claude-science, opened on the computer where the app was used. It covers projects, chats, files, and project memory. Anthropic had already given the end dates to app users and admins earlier in December 2026.

**If the question is cost:** As of the announcement, Claude Science was in beta and included in paid plans, and Anthropic made no change to pricing.

Team plans therefore share a deadline with Pro, Max, and Ultra, but share the admin condition and the sharing feature with Enterprise.